A version string, a set of beta values and a workspace ID can all travel as headers on a request for a Managed Agents session's resources. The version goes in `anthropic-version` and the workspace ID in `anthropic-workspace-id`, both as strings, while the beta values go in `anthropic-beta` as an array of AnthropicBeta. These are the three optional headers of List Session Resources, a beta endpoint of the Claude API.